**Classifying text with Claude: the insurance ticket example**

Classification means assigning each input to one category from a fixed set. The Claude Cookbook guide "Classification with Claude", written by Garvan Doyle and published on May 19, 2024, teaches the technique with a Python system that sorts insurance support tickets into 10 categories. Its code uses the model `claude-haiku-5-5`. The guide sets out to lift accuracy from 70% to 95%+ in stages, by combining three techniques: prompt engineering, retrieval-augmented generation (RAG, which supplies retrieved examples to the model as added context), and chain-of-thought reasoning.

The guide gives two reasons for using a large language model (LLM) here. First, LLMs have done well on problems that trouble traditional machine learning, namely those governed by complex business rules and those where training data is limited or of low quality. Second, an LLM can explain and justify its decision in natural language, so the classification process is easier to interpret and more transparent.

Work on the system proceeds in four steps:

1. **Data preparation.** Training data is readied for building the classifier, and test data is readied for assessing its performance.
2. **Prompt engineering.** A prompt template fixes the structure and format of each classification prompt.
3. **Implementing RAG.** A vector database stores embeddings of the training data so that relevant examples can be retrieved for a query.
4. **Testing and evaluation.** The finished system runs on the test data, and its predictions are compared with the expected categories.

By the end of the guide, a reader should be able to design classifiers that cope with intricate business rules, work from little training data, and return explainable results.